**Adding a CA to the tunnel without a valid setup token**

Adding its certificate authority (CA) to a Claude Enterprise MCP tunnel is one job for which setup needs a token. When a token is needed and no valid one is available, the repair to follow is "Run setup with a new token", not "Run setup again". Neither gets setup to run on an install deployed through `kubectl apply`: that method requires the certificate option called your own server certificate, and under that option setup doesn't run.